**Workspace Members endpoints in the Claude API's beta organization reference**

Workspace Members is a group of five endpoints in the beta organization part of the Claude API reference. All five sit under one base path, where `{workspace_id}` stands for the ID of the workspace:

```
/v1/organizations/workspaces/{workspace_id}/members
```

The five endpoints are List Workspace Members, Create Workspace Member, Get Workspace Member, Update Workspace Member and Delete Workspace Member. List and Create use the base path as it is, while Get, Update and Delete append `/{user_id}` to it.